**The `UserProfile` object**

`UserProfile` is the Claude API object that records an entity a platform serves through the API. The entity can be an individual, such as an end-user of the platform's product, or an organization, such as a company that the platform resells Claude access to. Each profile has an `id` of the form `uprof_...`. The Update User Profile endpoint, `POST /v1/user_profiles/{user_profile_id}`, returns an object of this type.